CONTRIBUTING.md for the Bedrock edition of Anthropic's Prompt Engineering Interactive Tutorial asks that a pull request focus on the specific change being contributed. The request appears in the step about modifying the code, and the maintainers give their reason directly: "If you also reformat all the code, it will be hard for us to focus on your change."